**No page loads until your application loads it**

Ask a supported model such as `claude-opus-5-6` to check an order form, and the API sends back requests for actions. It has no browser session of its own. Your code opens the page, clicks or types, and reports what happened. Claude then either requests more actions or writes its answer, and a text answer ends the cycle. This arrangement is the agent loop of the Claude API's browser use tool, in which the requests are called member tool calls and the code that performs them is called the executor.